The regulatory-legal plugin in Anthropic's claude-for-legal repository ships with two connectors in `.mcp.json`. Slack lets it search messages, read channels and find discussions, and Google Drive lets it search, read and fetch documents. Additional regulatory feed connectors can be added when partner URLs are available, and direct regulator RSS or email serves as a fallback.